**Which framework decides who may reach an MCP server?**

To let only permitted users reach the endpoints of a Model Context Protocol (MCP) server over HTTP, MCP relies on an existing standard as its core framework: OAuth 2.1, referenced as IETF draft `draft-ietf-oauth-v2-1-13` in the 2026-07-28 authorization guide. Any authorization or identity system that meets its requirements can be used. Servers on the stdio transport are the exception. They run locally and should retrieve credentials from the environment instead of using the OAuth flow.